`src/main/java` is the Java source directory that the Claude API quickstart creates for a project using the Anthropic Java SDK, and `QuickStart.java` is saved there. The project also receives a build file. Two tools must be installed beforehand: a JDK at version 25 or later, and either Gradle or Maven available on the `PATH`.

```bash
mkdir -p claude-quickstart/src/main/java && cd claude-quickstart
```